**Q: What static analysis and code style tooling does anthropic-sdk-php use, and how do I invoke it?**

Two tools cover this in the Anthropic SDK for PHP repository: PHPStan handles static analysis, and PHP CS Fixer handles formatting. The repository's CONTRIBUTING.md gives one script for each task. Linting uses:

```sh
$ ./scripts/lint
```

Formatting has its own script:

```sh
$ ./scripts/format
```

Both scripts sit in the `scripts` directory of anthropics/anthropic-sdk-php. Use `./scripts/lint` when you want to lint the code and `./scripts/format` when you want to format it.